**Choosing an output format by who receives it**

Ask where a Claude Agent SDK agent's result is headed. If a person will review it, squeezing a nuanced briefing of 200 words into five fields loses content, so free-text prose is the better choice. If an automated pipeline will consume it, the result needs a defined shape. That second case calls for structured outputs, the SDK feature that returns JSON checked against a schema the developer writes.